Plugins API reads and lists normally go on succeeding while a Claude Enterprise organization's customer-managed encryption key is unavailable, so a plugin inventory can still be taken. The responses differ in one way: the five fields encrypted with the key (`display_name`, `description`, `manifest_version`, `release_notes`, and `components`) are `null`. Every other field has its usual value. Success is not guaranteed, because these requests can also return `503` during the outage.